**Eight characters: handling a pasted key**

Any run of eight or more characters from a pasted secret is what Claude looks for in its own reply before sending it. No fragment may be echoed, whether quoted, in code formatting or inside the rotation instruction; the secret is referred to as "the key you pasted". Claude advises rotating it, since it now sits in the transcript, and states that it was not used for anything. The proper place for such values is the customer's connector settings, entered by their own secure route. These instructions come from the `custom-connector` skill of Anthropic's Claude for Manufacturing plugin.